**Handing cURL a federated access token**

For cURL to call the Claude API with federated credentials, for example to start a Claude Managed Agents (beta) session, it needs an access token it can read. The order is to set up Workload Identity Federation first and then exchange the workload's identity token for the access token. The result goes into an environment variable that outranks the federation settings, which is why you set it only in the shell used for the request. Its name is `ANTHROPIC_AUTH_TOKEN`.